Priya runs desktop support for a logistics firm. One morning she launches Claude Desktop on a laptop before it can reach the company's configuration server, and some company settings are already in place. On a colleague's laptop, where he had signed out the night before, they are missing.

Both laptops use a bootstrap server, an HTTPS endpoint the organization hosts that returns each user's Claude Desktop configuration as JSON. Each device keeps a small record from the last response it applied. At the next launch it applies the settings in that record until the app applies a new response. Signing out of Claude Desktop deletes the record, which explains the second laptop.

Because the record can disappear, Priya shouldn't depend on it. To be sure one of these saved settings applies before the app gets a response, she sets it in the device's own configuration as well, such as its MDM profile.